Bubble's internal evaluation suite was built after the no-code platform switched from its previous provider to Claude, and it benchmarks each model upgrade against quality, latency and cost. When Bubble moved to Claude Sonnet 4.6, the model matched the output quality of larger models at lower cost and with faster response times, according to the Bubble case study. Bubble reduced its inference costs, the cost of running the model, while maintaining app generation quality.